**A hand-rolled loader for a bakery franchise handbook**

To avoid sending an entire franchise handbook with every question, a bakery chain's developer wrote code that guesses which chapters to paste in. The guessing logic has become a project of its own.

Agent Skills handle staged loading by design, through progressive disclosure: Claude loads a Skill's information in stages as it is needed, rather than consuming context upfront. The approach works because a Skill lives on a filesystem. With a supported model such as `claude-sonnet-5-6`, each of a Skill's three content types loads at a different time:

- **Metadata**, the `name` and `description` in YAML frontmatter, loads at startup.
- **Instructions**, the body of `SKILL.md`, load when the Skill is triggered.
- **Resources and code**, the bundled files, load as needed.

The developer can put core procedures in `SKILL.md` and leave the long proofing tables in separate files.